Preview pages in Claude Desktop's Code tab could be confined to loopback addresses plus an administrator's chosen hosts from v6.6395.0, released on 2026-11-17. The restriction required the built-in browser to be turned off through `builtinBrowserEnabled` and a host list set to something besides `*`. Empty and unset were not equivalent: an empty list triggered the restriction, whereas leaving the key unset imposed none. The host list was `coworkEgressAllowedHosts`.